Late in a sprint, a developer who inherited a colleague's meeting client suspects that the sign-in reply is never reaching the code. He wants a one-line check before restructuring anything.

The partner-built Zoom plugin's Windows message loop guide, in Anthropic's knowledge-work-plugins repository, offers a quick test for Zoom Windows SDK apps. It adds logging inside the authentication callback, `onAuthenticationReturn(AuthResult ret)`:

```cpp
void onAuthenticationReturn(AuthResult ret) {
    std::cout << "CALLBACK FIRED!" << std::endl;  // Does this ever print?
}
```

He runs the app and watches the output. According to the guide, if "CALLBACK FIRED!" never appears, the app is not processing Windows messages. The test works because the SDK invokes a callback only after the application dispatches the message posted to its queue. The remedy is a loop using `PeekMessage()` or `GetMessage()` with `TranslateMessage` and `DispatchMessage`.